The `video-sdk/linux` skill in the partner-built Zoom plugin for Claude includes a feature table for the Zoom Video SDK on Linux. Eight features are marked as having full Linux support: session management, raw audio in PCM format, the virtual camera and mic, cloud recording, live streaming, live transcription, the command channel and chat. Each row of the table links to an example guide for that feature, such as `examples/chat.md` for chat.